# Questions and Answers About the Amass Connector

**How is the data arranged?**
The Amass Connector, available in the Claude marketplace for life sciences work, sorts its records into six "Cores," or collections by record type. They are BioMedCore, TrialCore, DrugCore, RegulatoryCore, GeneCore and PatentCore. PatentCore carries a Preview label.

**Where is the scientific literature?**
Literature lives in BioMedCore. The listing gives it 43M+ records, made up of peer-reviewed publications from PubMed/PMC together with conference abstracts from society meetings.

**Which tools retrieve a record?**
Each Core has its own record-retrieval tool:

```
get_amass_biomedcore_record
get_amass_drugcore_record
get_amass_genecore_record
get_amass_patentcore_record
get_amass_regulatorycore_record
get_amass_trialcore_record
```

**How many tools are there altogether?**
The total is 14. Besides the six retrieval tools above, the connector has six search tools, again one per Core, and two further tools named `get_amass_regulatorycore_document_section` and `send_feedback`.

**Is it meant only for scientific research?**
The listing names regulatory, patent and business uses too. These are regulatory intelligence for the FDA and EMA, comparison of drug approvals and labels, patent landscape and freedom-to-operate research, and due diligence and competitive intelligence.

**Does the listing mention AI agents?**
It does. AI agents that require grounded biomedical evidence are one of the workflows that the listing says Amass can power.